**Incident review: sessions with no repository after a switch to a self-hosted Claude Managed Agents server**

**What happened.** In this illustrative case, an engineering group redirected its existing workers (the processes that run an agent's tool calls) from Anthropic's hosted Managed Agents service to its own server. Sessions started and agents replied, but the repositories attached to those sessions were absent. The client application logged no errors.

**What was done correctly.** Reusing hosted-service workers is supported. The process that polls for work had received the three values printed by the `cma-server-admin` CLI: `ANTHROPIC_BASE_URL`, `ANTHROPIC_ENVIRONMENT_ID`, and `ANTHROPIC_ENVIRONMENT_KEY`. It was started with `histchars`, `HISTFILE`, and `INPUTRC` set. The production changes were in place too: session containers held no environment key, read the work item's secret from a file, and used a reachable server address.

**Cause.** The move has one more requirement, which is to check each session's image against the custom sandbox image requirements. Nobody did, and containers still started the worker directly:

```bash
ant beta:worker run ...
```

On a self-hosted server, a worker launched without `cma-with-repositories` runs its session with no repository, and nothing reports the gap to the client.

**Fix.** The group took two scripts from the release archive and marked both executable:

| Archive file | Installed as | Purpose |
| --- | --- | --- |
| `image-build/with-repositories.sh` | `/usr/local/bin/cma-with-repositories` | Clones one session's repositories |
| `image-build/with-egress.sh` | `/usr/local/bin/cma-with-egress` | Points the session's tools at the egress gateway, if the server runs one |

The start command became:

```bash
cma-with-egress cma-with-repositories ant beta:worker run ...
```

**Images that needed no command change.** One image ran the archive's `kubernetes/sandbox/worker.sh`. That script starts the worker behind both wrappers on its own, so the prefix is not added there.